Having AI do the work and using AI to genuinely learn are two different things, and telling them apart is a skill that students can be taught. So is using AI as a thinking partner that strengthens learning and career development while leaving one's own critical thinking and creativity in place. Both are taught in the Claude Academy course AI Fluency for students.